Two assistants power an escape-room design tool. One suggests prop names and needs no tuning. The other checks long puzzle chains, and the developer wants to store a higher effort setting along with the model choice but cannot see where it goes.

In Claude Managed Agents (beta), the `model` field of an agent, the reusable configuration behind each session, takes two forms. For the prop namer, a plain model ID string is enough:

```json
"claude-opus-5-6"
```

For the puzzle checker, the field accepts an object that carries settings next to the ID:

```json
{"id": "claude-opus-5-6", "speed": "standard", "effort": "high", "inference_geo": "global"}
```

Within that object, `effort` accepts `low`, `medium`, `high`, `xhigh` or `max`, and `inference_geo` accepts `"us"` or `"global"`. Effort, speed and inference geo are all set through the object form, so the puzzle checker needs the object.